Model support for the `system.message` event in Claude Managed Agents, which appends system-level context partway through a session, breaks down by family as follows:

- Claude Fable: 5, 5.1 and 5.2
- Claude Mythos: 5, 5.1 and 5.2
- Claude Opus: 4.8 and later
- Claude Sonnet: 5.5 and later
- Claude Haiku: 5.5

The list refers to the agent's primary model. If that model is unsupported, as Claude Sonnet 5 is, the event is rejected.